Reply mode is the Claude Tag setting for how Claude takes part in a Slack channel, and a stored reply mode cannot be cleared: a Claude Tag API request that sets it to `null` returns `400`. The same status answers a request that clears a stored environment that is a restricted runner pool, meaning one that only some members may use and that an organization owner chooses in claude.ai. The API is in beta, for Claude Enterprise organizations only.